**Q: When a new Claude model comes out, how does Cresta work out whether Conductor got better or worse?**

A: Cresta measures Conductor, its agent builder, on how well it builds agents, using a set of build tasks:

- Build a new agent
- Write a test case for one
- Change an agent that already exists
- Perform root cause analysis

These tasks double as a safety net. When a new Claude model launches, or when the Conductor framework is updated, Cresta reruns the evaluations with the same tasks and the same scoring. The results show what improved and what still needs work before anyone commits to the change.